A research tool that Tomás built runs several rounds of searching before it answers, and his users cannot tell whether it is still busy or has silently died. He split it into a start tool and a check tool, leaving the model to keep asking. The Model Context Protocol proposal SEP-1686 (Tasks, created 2025-10-20) describes a purpose-built alternative. A task there is a durable state machine that wraps a request and carries information about that request's execution state. It serves two purposes: the requestor, meaning the side that sent the request, polls the task for its state with `tasks/get`, and it collects the result later with `tasks/result`. SEP-1686 records the experimental feature of the `2025-11-25` specification; the draft specification moves tasks into the `io.modelcontextprotocol/tasks` extension.